Beekeepers log hive inspections in fields with little signal, so a mobile app holds on to the login token and forwards it to the server at the next sync, often an hour later. By then the server's library rejects it as expired, and the developer is tempted to skip the check.

The rejection is correct. An ID token from signing in with Claude (a Beta Service on Claude Platform) is a signed JWT that expires 10 minutes after issue. Four claims describe the token itself:

- `iat` is the issue time.
- `exp` is the expiry time.
- `nbf` is the time before which the token isn't valid.
- `jti` is the token's unique ID.

An app must validate the ID token before it uses any claim, so skipping the check isn't an option. The app should hand the token over for validation within those 10 minutes.